**Q: Are network secrets in Claude Code an Enterprise-only thing? And will they work in our self-hosted environment?**

They aren't limited to Enterprise: Pro, Max, Ultra, Team, and Enterprise plans all have them. A network secret is an API key or token stored on a cloud environment, which Anthropic's agent proxy adds to a session's requests.

Your self-hosted environment can't use them, though. Three conditions apply:

- The environment must be Anthropic-hosted, as self-hosted environments don't have network secrets.
- The API has to accept connections from the internet, since requests leave from Anthropic's network.
- Your organization can't be using customer-managed encryption keys, which prevent saving network secrets.

On Team and Enterprise plans, people with the Admin or User role also face limits on how they add secrets.